To estimate S3 storage costs for a gardening-supply chat assistant, an analyst needs to know how long each kind of file lingers. In a bucket built with the Terraform file for Enterprise Frontier Safeguards (EFS) on Claude Platform, two variables set the clocks, and an expired file first becomes a noncurrent version.

A transcript expires after `transcripts_expiry_days` (1 to 28, default 28, changed only if Anthropic gives another number), and its noncurrent version goes 3 days later. A review summary expires after whichever is shorter, `transcripts_expiry_days` or `review_expiry_days`, and remains noncurrent for at most 3 days.

Cases, notices and your responses last `review_expiry_days`, counted from when each is written or replaced. They then remain as noncurrent versions for that same number of days again. Deleting all of a file's versions removes it at once.